**Unattended jobs and Managed Agents sessions**

When nobody is sitting at a keyboard, as with a shell script, the `ant` CLI commands to use for a Claude Managed Agents session are `ant beta:sessions:events stream` and `ant beta:sessions:events send`. The reason is that the live view meant for a person watching and steering a session depends on an interactive terminal. That view belongs to `ant beta:sessions connect` (CLI 1.32.0 or later), which has this dependency whenever `--web` is absent.